After a farm co-op approves paying for its own Claude usage, a crop-advisory dashboard shows a multi-page survey and finishes the link only when the survey is submitted. Co-ops that answer slowly never end up linked.

The delay is the cause. In Linked billing on Claude Platform (beta), the approval callback delivers an authorization code that expires after 5 minutes. The back end should exchange it at once, as soon as the callback's `state` and `iss` check out and no `error` is present, and show the survey afterward.

Three things travel to `auth.claude.com` with the code:

- the PKCE code verifier, the random secret stored when the approval began, which proves that this back end started it
- the redirect URI from the pushed authorization request, the earlier server-side call that passed the approval's details
- a client assertion

An expired code makes the exchange return `invalid_grant`.